The selling point of a home-budgeting chat app is a slider that lets users ask for a quick answer or a careful one, mid-conversation. Behind it, the code sends a per-message effort change, which sets a new `output_config.effort` level partway through the chat. With thinking turned off, the Claude API replies with a 400 `invalid_request_error` saying "effort cannot change when thinking is disabled on this model".

Removing the change would clear the error, but it would also remove the slider. The fix that keeps the feature is the one the message calls "enable thinking", which means adaptive thinking. A request gets it in either of two ways. It can leave the `thinking` parameter out entirely, or it can state the type:

```json
"thinking": {"type": "adaptive"}
```

On Claude Sonnet 5.5, `"between_tools"` counts as thinking off, so that value has to be replaced in the same way.